**Our database schema has roles `user` and `assistant`, nothing else. Will that matter for Claude API preserved thinking?**

It matters as soon as you append `role: "system"` messages partway through a conversation. Preserved thinking checks that the history before a replayed thinking block is unchanged, and those messages are part of it.

A store that can't hold them leads to one of two breaks. Re-rendering such a message in place is `system_block_rerendered`. Dropping several, as happens when a sub-agent transcript is replayed without them, is `system_blocks_stripped`. The request-diff script `prefix_diff.py` reports these as `messages[i] (system) changed` or `removed`.

Extend the schema so that mid-conversation system messages are saved with the transcript, and replay them verbatim.